One row in Marcus's usage log looks broken: a message from his support-ticket agent shows zero input tokens and zero output tokens, and it appears right after the agent's history was summarized.

That row is the compaction response from the Anthropic Python SDK tool runner. With the `compact-2026-09-04` beta, `runner.compact_before_next_turn()` has the API summarize earlier messages, and the runner yields the result like any other message. Its top-level `usage.input_tokens` and `usage.output_tokens` are 0, and what the compaction cost is in `usage.iterations`. Marcus can recognize the message by `stop_reason == "compaction"` and read the summary from `message.content[0].content`:

```py
for message in runner:
    if message.stop_reason == "compaction":
        print(message.content[0].content)
        print(message.usage.iterations)
```

The compaction response doesn't count towards `max_iterations`, so it uses up none of the limit that he set for the run.